Hana is filling in the setup notes for a small script that posts shift reminders under a café owner's name in Zoom chat. Three lines are still blank: the address to call, the permissions to request, and the kind of text the message can hold.

The Zoom Plugin's API Selection Guide lists all three for the Zoom Team Chat API, the API that sends messages as an authenticated user. Messages are sent with this request:

```
POST https://api.zoom.us/v2/chat/users/me/messages
```

The scopes, meaning the permissions the app asks for, are `chat_message:write` and `chat_channel:read`. The message format is plain text or markdown, so Hana can write a reminder in either form. Rich cards and buttons are not available through this API; they belong to the separate Chatbot API.